A plant biologist has a folder of raw sequencing reads from her own experiment and also wants to reanalyze a published dataset. She wonders whether one tool can handle both. The nextflow-development skill, part of the Bio-Research plugin in Anthropic's knowledge-work-plugins GitHub repository, covers both cases. It runs nf-core bioinformatics pipelines on local FASTQ files or on public datasets from GEO/SRA. Three pipelines are supported: rnaseq, sarek and atacseq, for RNA-seq, WGS/WES and ATAC-seq data.

She does not need a special phrase, because the skill triggers on ordinary vocabulary from this work. Its triggers are nf-core, Nextflow, FASTQ analysis, variant calling, gene expression, differential expression, GEO reanalysis, GSE/GSM/SRR accessions and samplesheet creation. Asking about gene expression in her FASTQ files matches it, and so does mentioning an accession such as GSE110004.